# Worked example: an edge-case pass on an HTTP MCP server

A developer has a Model Context Protocol (MCP) server at `https://api.example.com/mcp`. It connects, and ordinary calls succeed in the MCP Inspector. The next job is to test the edges.

Because this server speaks HTTP, the plan must cover both protocol eras. The Inspector's protocol era setting defaults to `legacy`, and `modern` exercises the 2026-07-28 behavior. A pass run only with the default would leave the modern era untested. The server here is an ad-hoc target, given on the command line, so the era is passed at launch:

```bash
mcp-inspector --server-url https://api.example.com/mcp --transport http \
  --protocol-era legacy

mcp-inspector --server-url https://api.example.com/mcp --transport http \
  --protocol-era modern
```

The era can also be chosen in Server Settings, or with `protocolEra` in the catalog file, the Inspector's writable server list.

Under each era, the developer works through three kinds of test:

1. **Invalid inputs.** Tools receive values they should not accept.
2. **Missing required prompt arguments.** A prompt is requested with one of its mandatory arguments left out.
3. **Concurrent calls.** The server handles several calls at the same time.

Seeing a failure is not enough to pass a test. For each bad request, the developer reads the error that came back and asks whether it is the one the server was meant to give. The goal of this pass is to verify that the errors were designed as deliberately as the successful responses, in `legacy` and in `modern` alike.